Copying a list of seed events from a scheduled deployment into a Claude Managed Agents session create request can fail, because the two do not accept the same event types. A deployment's list may contain a `system.message`, and a session's may not. What a session takes at creation is user messages (`user.message`) and an outcome definition (`user.define_outcome`), 50 events at most. These rules govern the session's `initial_events` field.